**What `null` means in `course_title` and `badge_issued_at`**

`course_title` on a Claude Academy enrollment in the Admin API gives the course's title in English, such as `Claude Code 101`. It is `null` when the course isn't offered to your organization. `badge_issued_at` gives the UTC time at which the member received the course's badge, and it is `null` while the member doesn't hold that badge.

```json
"course_title": "Claude Code 101",
"badge_issued_at": null
```

These values describe a course offered to the organization and a member without its badge.